`global` is the location for Claude Models on Google Cloud (Anthropic managed). It is the default of `ANTHROPIC_GOOGLE_CLOUD_LOCATION` and should be left unchanged. The regional and multi-region endpoints of Vertex AI, the Google-operated offering, have no match on this platform. Check data-location needs before migrating from Vertex AI. US-only inference is available by setting `inference_geo: "us"` on each request.